Inside a factory's network, a PHP shift-handover tool occasionally can't reach Claude. The network team asks the developer what exactly went wrong underneath, and her log shows only that the connection did not succeed.

The Anthropic PHP SDK keeps that detail on `Anthropic\Core\Exceptions\APIConnectionException`. Calling `getPrevious()` on it returns the underlying exception, which shows why the connection failed or timed out. The method returns `null` when there is no underlying exception, so the logging code has to allow for that:

```php
try {
    $message = $client->messages->create(
        maxTokens: 1024,
        messages: [['role' => 'user', 'content' => 'Summarize the shift notes.']],
        model: Model::CLAUDE_OPUS_5_6,
    );
} catch (\Anthropic\Core\Exceptions\APIConnectionException $e) {
    $cause = $e->getPrevious();
    error_log($cause?->getMessage() ?? 'No underlying exception');
}
```

The null-safe operator `?->` prevents a second error when `$cause` is `null`. The logged message is what she can pass on to the network team.